**Can I turn off the reasoning between tool calls for an agent running in Managed Agents? I expected to pick that myself.**

Interleaved thinking, meaning Claude's reasoning after one tool result and before the next call or answer, is always on in Managed Agents. The reason is structural: interleaved thinking belongs to adaptive thinking, and Managed Agents sets adaptive thinking for you. Compare that with the Messages API, where the same feature is described as on by default.

Always on describes the capability, and it doesn't promise a thinking block after each result. With adaptive thinking on a supported model such as Claude Opus 5.6, Claude decides when a result calls for more thought. Claude Opus 4.5 and Claude Haiku 4.5 aren't listed for interleaved thinking in Managed Agents.